A language-tutoring app's Go backend logs only "Claude call failed" when something goes wrong. The on-call engineer wants to ask Anthropic support about one failing call but has nothing that identifies it.

The Anthropic Go SDK already hands over the details. Whenever the Claude API responds with a non-success status code, the returned error has type `*anthropic.Error`. It contains the `StatusCode`, the `*http.Request`, the `*http.Response`, and the JSON of the error body, exposed much like other SDK response objects. It also carries `RequestID`, taken from the response headers, which helps when troubleshooting with Anthropic support.

The engineer extends the logging after each call, where `err` is the error from `client.Messages.New()`:

```go
var apierr *anthropic.Error
if errors.As(err, &apierr) {
	fmt.Println(apierr.StatusCode, apierr.RequestID)
}
```

The next failure leaves both a status code and a request ID in the log.